Doubling a thinking budget from 4,000 to 8,000 cost a full cache rewrite in a conversation on Claude Sonnet 4.6 that had its cache breakpoint in the first message. While the budget stayed at 4,000, the repeat request read 1,370 tokens from the prompt cache and wrote none. After the increase it read nothing and wrote all 1,370. Any change to `budget_tokens` in deprecated extended thinking causes cached messages to miss, and cached tools and system prompts may miss along with them.